**Q: After 40 rounds, my `messages` array holds 40 copies of one system reminder with `clear_at` set. Am I billed for all 40, and does the model read them all?**

No on both counts. Those entries are turn-scoped system messages, a Claude API beta (header `mid-conversation-system-clear-at-2026-08-21`) in which a `role: "system"` entry carries `clear_at: "next_user_message"`. As soon as a later user message exists in the conversation, the API clears the earlier copies. The model reads only the most recent one.

Clearing doesn't remove anything from your array, which is why you still count 40. The 39 cleared entries are invisible to the model and cost no input tokens. Leave them as they are: with Claude Fable 5.1, deleting or rewriting them edits earlier turns and invalidates the thinking blocks that followed.